To display a server's prompt template and know which inputs it takes, a Model Context Protocol (MCP) client needs its identifier (`name`), display name (`title`), `description`, `icons` (`src`, `mimeType`, `sizes`) and `arguments` (`name`, `description`, `required`). All of these can appear on an item of the `prompts` array returned by `prompts/list`. The example in specification version 2026-07-28 is `code_review`, titled "Request Code Review", whose argument is marked mandatory like this:

```json
{"name": "code", "description": "The code to review", "required": true}
```